Rashid's team reaches Claude through Claude Platform on AWS. As the cloud engineer, he wants to list the available models from a shell that already holds AWS credentials, but the snippet a colleague sent targets `api.anthropic.com` with an API key.

List Models (beta, `GET /v1/models`) has its own request form on Claude Platform on AWS. The host includes the AWS region, the request is signed with AWS SigV4, and a header names the workspace:

```bash
curl https://aws-external-anthropic.$AWS_REGION.api.aws/v1/models \
    -H 'anthropic-version: 2026-10-21' \
    --aws-sigv4 "aws:amz:$AWS_REGION:aws-external-anthropic" \
    --user "$AWS_ACCESS_KEY_ID:$AWS_SECRET_ACCESS_KEY" \
    -H "x-amz-security-token: $AWS_SESSION_TOKEN" \
    -H "anthropic-workspace-id: $ANTHROPIC_AWS_WORKSPACE_ID"
```

`--aws-sigv4` makes curl sign the request, using the access key pair given to `--user`. The session token goes in `x-amz-security-token`, and the workspace ID goes in `anthropic-workspace-id`. Rashid sets the five environment variables shown and runs the command.